Querying Brightcove analytics from Claude draws on tools named for what they get. An analytics summary has `analytics_get_summary`, real-time viewers have `analytics_get_realtime_viewers`, and account CCU has `analytics_get_account_ccu`. Live data is covered by `analytics_get_live_events` and `analytics_get_live_timeseries`. For SSAI, impressions, ad requests and session summaries map to `analytics_get_ssai_impressions`, `analytics_get_ssai_ad_requests` and `analytics_get_ssai_session_summary`. These tools belong to the Brightcove MCP server, offered in the Claude marketplace as the Brightcove plugin.